**`session_thread_id` links subagent calls to thread status events**

`session_thread_id` appears on both tool calls and thread status events in Claude Managed Agents (beta), and the Python reference tool loop (Python 3.11+, `anthropic` 2.19.0+) matches on it. When the server closes a subagent's call, the session stream may show nothing except the thread's status. The loop's `drop_thread` helper deletes every call with that thread ID: always on termination, and on idle unless the stop reason is `requires_action`.

```python
case "session.thread_status_idle":
    if event.stop_reason.type != "requires_action":
        drop_thread(event.session_thread_id)
case "session.thread_status_terminated":
    drop_thread(event.session_thread_id)
```